The IDC Business Value Solution Brief for Claude Code, an Anthropic-sponsored study of four U.S. organizations, measured how much time developers said they saved with the coding agent. According to IDC, software engineering teams using Claude Code reported an average time saving of 46.7% across the four organizations. That percentage is the equivalent of 18.7 hours of capacity per developer in a 40-hour week.